The Indeed integration for Claude comes with two tools. They are listed by name on its page in the Claude marketplace on claude.com:

- `search_jobs`
- `get_job_details`

The same page describes the integration as able to search and retrieve job listings, access detailed job descriptions and requirements, and provide direct job links to users.